Research used with the Google Workspace integration has several business applications that Anthropic suggested for Claude on April 15, 2025. Marketing teams can have Claude gather competitive intelligence from the web and pull product specs, positioning and strategy documents into launch plans. Sales teams can get briefing documents for client meetings, built from correspondence history, calendar invitations with meeting notes and the latest updates about the prospect's company. Engineers can have Claude analyze design documents and system specifications alongside external API documentation, implementation patterns and security best practices.